Weather conditions and daily weather summaries each come in a plain version and an aggregated version in one plugin on the Claude marketplace. For daily summaries, the tools are `xweather_get_daily_weather_summaries` and `xweather_get_aggregated_daily_weather_summaries`; for conditions, they are `xweather_get_weather_conditions` and `xweather_get_aggregated_weather_conditions`. These four form the conditions and summary group of Vaisala Xweather.